**Turning off tracing in the Anthropic.Aws C# client**

An application that doesn't want OpenTelemetry spans from the Anthropic C# SDK has two ways to switch tracing off, and one of them is enough. Both concern the native tracing that arrived in the SDK's AWS package, Anthropic.Aws, with release 0.6.0 on 2026-10-14. To do it without touching code, set an environment variable:

```text
ANTHROPIC_OPEN_TELEMETRY=false
```

To do it in C#, initialize the client with this setting:

```csharp
OpenTelemetry = false
```